In the mockup for a garden design app, a side panel labeled "Second opinion" shows what a stronger model suggested while a faster one drafted the planting layout. The backend engineer has sketched a job that fetches those suggestions from Anthropic an hour later.

That job would find nothing. The app uses the advisor tool (beta, Messages API, type `advisor_20260301`), which lets the fast executor model consult an advisor model partway through generating. The advisor's output is returned in the API response, in an `advisor_tool_result` block, and nothing is stored server-side after the response. The backend therefore saves whatever it needs when the response arrives.

The advisor tool is eligible for zero data retention, with restrictions on Covered Models. A Covered Model such as Claude Opus 5.6, including as advisor, requires 30-day retention unless the organization qualifies to use it with zero data retention.